Writing a whole file and adding text at a line position are separate operations in the Claude API's text editor tool, `text_editor_20250728`. For a whole file, Claude supplies `path` and `file_text`, and the application writes new or replacement content, backing up any file already at that location; this is the `create` command. For an addition, Claude supplies `path`, `insert_line` and `insert_text`, and the text goes after that line, with 0 placing it at the very start; this is the `insert` command.